`anthropic-safeguards-media` is an S3 Inventory configuration in the Terraform setup for a customer-held Enterprise Frontier Safeguards (EFS) bucket on Amazon S3. Like `anthropic-safeguards-slab`, it delivers to the prefix `safeguards-data/inventory`, while `anthropic-slab` and `anthropic-media` deliver to `inventory`. All four run daily, produce Parquet, include all object versions and write into the same bucket. Delivery depends on the policy statement `S3DeliversInventoryReports`, which lets `s3.amazonaws.com` put the reports only if the source account and source ARN are the bucket's own and `s3:x-amz-acl` equals `bucket-owner-full-control`.